Luis is writing a dispatch screen for a plumbing company. It should react when a call rings, when it connects, when it ends and when its log is complete, and he needs the names of the messages that mark those moments.

The Smart Embed postMessage bridge example in the phone skill of the partner-built Zoom plugin (anthropics/knowledge-work-plugins repository) routes four Zoom Phone Smart Embed event types to one handler, `handlePhoneEvent`. Here `payload` is `event.data` from the `window` `message` listener, after the origin has been validated:

```javascript
switch (payload.type) {
  case 'zp-call-ringing-event':
  case 'zp-call-connected-event':
  case 'zp-call-ended-event':
  case 'zp-call-log-completed-event':
    handlePhoneEvent(payload);
    break;
  default:
    break;
}
```

Any other type reaches the `default` case, which does nothing. That matches the example's advice to keep the event dispatcher tolerant of new event types, so Luis's screen simply skips messages that it doesn't handle.